A data scientist new to single-cell work has two failed training runs on his screen. In the first, training diverged. In the second, the loss came out as NaN. He is using scVI, a model that removes batch effects from scRNA-seq data, and he assumes that one setting will fix both runs. The troubleshooting table for scVI and scANVI in the scvi-tools skill of Anthropic's bio-research plugin gives them different causes. Diverging training comes from a learning rate that is too high, and the fix is to reduce the learning rate and increase `batch_size`, an argument to `model.train`. NaN loss comes from bad data, so the table says to check for all-zero cells or genes. His first run needs new training settings, and his second needs an inspection of the input data.